A coding assistant built on the Claude API runs long sessions with compaction, a step that the server performs as part of a request. Its cost dashboard records only the top-level token counts from each response, and the developer is unsure whether those numbers tell the whole story for the requests where compaction ran.

For those requests, the detail sits one level deeper. When a Claude API request runs a server-side step such as compaction, that step's tokens are itemized under `usage.iterations`. The way to account for the request is to sum the iterations rather than read the top-level counts alone.

In practice the developer logs the whole `response.usage` object per request instead of a few chosen totals. The dashboard then checks whether a response carries `usage.iterations` and, where it does, adds up the entries when profiling where tokens go.